**`stop_reason == "max_tokens"` in a subagent response**

`stop_reason == "max_tokens"` marks a response that reached its output limit, which is `max_tokens=64000` for subagents in Anthropic's Python orchestration mode example for the Claude API. The subagent loop does not retry or discard the response. It joins the text blocks produced so far, adds a warning line, and returns the combined string, making the truncation visible to the caller.

```python
if response.stop_reason == "max_tokens":
    text += "\n\n(warning: subagent response was truncated at max_tokens)"
return text
```